Usage and cost reports give a free route to a baseline cost per task for a Claude API project, but they provide only part of the calculation. The reports supply the dollars. The per-task denominator, meaning the number of tasks that the spend is divided by, must come from the project's owner or from the application's own logs. The `/claude-api cost-optimize` workflow combines the two when computing a baseline from history.